Two middle schools in one district use different math programs, and the department head who observes both asks whether lesson plans from Claude for Teachers will follow different arcs in each building.

They follow the same one. The math reference of the `k12-lesson-plan-creation` skill branches on whether the teacher is confirmed to use Illustrative Mathematics (IM), yet both branches use this sequence:

Launch → Explore → Discuss → Synthesize → Exit Ticket

For IM-confirmed lessons Claude is told to use the sequence exactly; for lessons that are not IM-confirmed the same sequence applies, labeled problem-based. What differs between branches is the terminology, the discussion routines and the grade-band guidance. For all lessons, the reference also tells Claude to keep both overall timing and the timing of each part realistic and not to overload the lesson.